The run summary template of `/oc-status`, a skill in the litigation-legal plugin of Anthropic's claude-for-legal repository, contains two tables. "Drafted for" lists each matter with its outside counsel (OC) lead, last-updated date and reason for inclusion:

```markdown
| Matter | OC lead | Last updated | Reason for inclusion |
|---|---|---|---|
| [slug] | [lead] | [date] | [stale / upcoming deadline / --all / --slug] |
```

"Skipped" pairs each omitted matter with a reason, such as a recent update or a missing OC email in the log. For the missing email, the template points to `/matter-update [slug]`.